**Q: I'm building case-law search for a small firm. Someone suggested voyage-law-2. Any catches before I commit?**

`voyage-law-2` fits the subject matter, as Voyage AI optimized it for legal retrieval and RAG (retrieval-augmented generation). Three details deserve attention.

Its context length is 16,000 tokens, half of the 32,000 that Voyage AI's other text embedding models have, so a long court opinion reaches the limit sooner. Its output is fixed at 1024 dimensions, without the 256, 512, and 2048 options found on models such as `voyage-4`. It is also listed among the previous-generation models, so look up its lifecycle status and recommended replacement in MongoDB's documentation, on the page titled "Model deprecations, lifecycle states, and support."